A developer at a bakery chain is wrapping a Claude Haiku 4.5 agent that plans overnight production. Having found no switch for reasoning in Claude Managed Agents, she assumes the agent answers without any and starts drafting a workaround that makes separate calls to do the reasoning first.

The workaround isn't needed to get thinking. On Claude 4.5 models such as Claude Haiku 4.5, Managed Agents turns on manual thinking itself. Manual thinking means Claude reasons against a token budget, and here that budget is fixed: she can neither increase it for the holiday rush nor reduce it for quiet nights.

Extended thinking, where the developer chooses `budget_tokens`, is not available in Managed Agents and exists only on the Messages API, where it is a legacy feature. To influence depth inside Managed Agents, she sets effort on the agent's model.